# How to read response headers with the Anthropic Python SDK

An ordinary `client.messages.create(...)` call in the Anthropic Python SDK hands you a parsed message. When you also need HTTP headers or other metadata from the Claude API response, route the call through `.with_raw_response`, a property available on each resource and on the client itself.

**Step 1: Make the request through the property.** The arguments stay the same as in the normal call.

```python
from anthropic import Anthropic

client = Anthropic()

response = client.messages.with_raw_response.create(
    max_tokens=1024,
    messages=[{"role": "user", "content": "Hello, Claude"}],
    model="claude-opus-5-6",
)
```

**Step 2: Read a header.** The result is an `APIResponse` object, and its `.http_response` attribute holds the underlying `httpx2.Response`.

```python
print(response.headers.get("request-id"))
```

**Step 3: Recover the message.** Calling `.parse()` gives you the object that `messages.create()` would have returned.

```python
message = response.parse()
print(message.content)
```

**Step 4: Convert it if you need plain data.** The parsed message is a Pydantic model, so `message.to_dict()` yields a dictionary and `message.to_json()` yields a JSON string.

**On the async client.** With `AsyncAnthropic`, these methods return an `AsyncAPIResponse` instead. Its `.parse()`, `.read()`, `.text()`, and `.json()` methods must be awaited, so step 3 becomes `message = await response.parse()`.

Keep the timing in mind as well: `.with_raw_response` reads the whole body at the moment you make the request. The exception is a method that streams its result, as happens with `stream=True`.